**Briefing: Enterprise Frontier Safeguards (EFS)**

**What happened.** Anthropic announced Enterprise Frontier Safeguards, abbreviated EFS, in the Claude changelog on September 1, 2026. The entry was titled "Enterprise Frontier Safeguards announced." It told eligible enterprises that they could now request access, and it said that the rollout would start later that fall. On the day of the announcement, then, EFS was open to access requests but was not yet ready.

**What EFS is meant to do.** Anthropic described EFS in the future tense, as something still to arrive. In the company's words, when EFS is ready "it will combine the privacy of zero data retention with safeguards for detecting misuse." That description joins two elements in one offering: the privacy that zero data retention gives a customer, and safeguards whose purpose is to detect misuse.

**Who the entry addressed.** The changelog filed EFS under the Security department and tagged it for two account types, Enterprise and API. Anthropic extended the invitation to request access to eligible customers, not to all customers.

**What an interested customer does.** The first step that Anthropic named is a request. An eligible customer asks for access to EFS by using the form in Anthropic's announcement.